**Redirects and credentials in the Ruby SDK upgrade**

*Checklist time: we're moving a Rails app to the Anthropic Ruby SDK for API version `2026-10-21`. Our load balancer sometimes redirects. Any interaction with auth?*

There is one. When the Ruby SDK follows a redirect to another origin, it drops the `Authorization` header. The API key used to travel in `X-Api-Key`, but on `2026-10-21` it is sent as `Authorization: Bearer <key>`, so the redirected request arrives without the key.

"Another origin" is wider than another hostname: a redirect from `http` to `https` on the same host counts too. Check whether the address your client calls answers with such a redirect. The header change applies to `api_key:` and `ANTHROPIC_API_KEY` on `Anthropic::Client`, and to `api_key:` and `ANTHROPIC_AWS_API_KEY` on `Anthropic::AWSClient`.